**Outlook on Windows is current, but Claude's features still fail**

Keeping Outlook and Microsoft 365 updated on Windows does not guarantee that Claude for Outlook can search, read attachments, or change a draft you have open. Add-ins are displayed by a separate component that updates on its own by default, and these features may break when it is at version 137 or earlier. That component is the Microsoft Edge WebView2 Runtime. If yours is behind, its updates may be under your organization's control, so request the latest version from IT and restart Outlook afterward.